`mount_path` overrides the default clone location of a `github_repository` resource in Claude Managed Agents (beta). Its value is a directory under `/workspace` in the session sandbox. When the field is left out, the clone goes to `/workspace/<repo-name>`. The Python entry below places a repository named `backend` in `/workspace/repo` instead of `/workspace/backend`:

```python
{
    "type": "github_repository",
    "url": "https://github.com/org/backend",
    "mount_path": "/workspace/repo",
    "authorization_token": "ghp_your_github_token",
}
```